For a greeting-card verse generator, a developer keeps two scripts. One asks Claude for verses and grades them. The other, written later, sends the same prompts again and saves the text so that humans can read it. Some verses marked as failures look fine in the saved files.

That arrangement is invalid for the `/claude-api hillclimb` flow, where an app is improved round by round against a fixed eval. A case's transcript and its score must come from the same model call. Re-running the model to collect a transcript produces a separate sample, so the grade describes one verse while the developer is reading another.

The repair is to merge the scripts: make one call per case attempt, grade that output, and store that call's full transcript, `model`, `usage` and grade dict together.